The night before a lesson on the water cycle, Mrs. Okafor usually fills scrap paper with diagrams, crossing out versions until one explains the idea in the right order. She would like a collaborator who can draw while she thinks.

Claude can play that part. As she works through how to teach the concept, Claude sketches alongside her, and the visual streams in as part of the back-and-forth. She describes her approach, sees the sketch take shape, and responds with her next thought. The visual serves first as a thinking tool for her preparation. It becomes a teaching tool only if she chooses to take it further. Claude Academy lists this use of Claude as "Bring your whiteboard lesson to life" among its tasks to try.